**What is Notability Learn, and what does Claude have to do with it?**

Notability is a digital note-taking app from a software startup based in North America. Millions of students and professionals use it to capture ideas by handwriting, typing and recording audio. Notability Learn is the app's AI study layer. It uses Claude, Anthropic's AI model, to take the notes a student has already written and turn them into study material: flashcards, quizzes and summaries. The input is the student's own notes, so the material covers what that student captured in class.